To send Anthropic feedback about the model router in unified Claude, an Enterprise plan organization that has turned on this beta feature uses the Auto model page in Analytics. At the very bottom of that page sits a box for reporting both what works and what doesn't. Its prompt reads "How is Auto working for your organization?"